**Q: I'm looking at the September 2025 version of Claude's web fetch tool. Which settings does its definition take, and are there any for domains or limits?**

Yes, there are fields for both. In the beta Messages API, that definition is `BetaWebFetchTool20250910`, with `type: "web_fetch_20250910"` and `name: "web_fetch"`. All other fields are optional. `allowed_domains` and `blocked_domains` are arrays of strings, `max_uses` and `max_content_tokens` are numbers, and `citations` is an object with an `enabled` boolean. The remaining fields are `allowed_callers`, `cache_control`, `defer_loading`, `strict` and `url_sources`.

```json
{
  "type": "web_fetch_20250910",
  "name": "web_fetch",
  "allowed_domains": ["example.com"],
  "max_uses": 5,
  "citations": {"enabled": true}
}
```

The domain and the number are sample values. Later-dated web fetch definitions, such as `BetaWebFetchTool20260318`, are separate objects.